**Which terms govern IP allowlisting for Claude organizations, and can I write a runbook assuming it stays as it is?**

The feature is offered under your organization's agreement with Anthropic, for example the [Commercial Terms of Service](https://www.anthropic.com/legal/commercial-terms) and the [Service Specific Terms](https://www.anthropic.com/legal/service-specific-terms). As for the runbook, don't treat today's behavior as fixed. IP allowlisting, which limits covered requests to the IP ranges your organization trusts, has beta status, and both its settings and its behavior can change while the beta lasts. Mark those steps as subject to change, and recheck them against the current product before relying on them.